A staff attorney asks about a narrow scheduling rule in a state where the company has only a few employees, and the firm's research database comes back nearly empty.

The "No silent supplement" rule in Anthropic's wage-hour-qa skill (employment-legal plugin, anthropics/claude-for-legal) covers this. When the configured legal research tool, whether Westlaw, CourtListener or a firm platform, returns few or no results, Claude reports what it found and stops. It does not fill the gap from web search or model knowledge without asking. It states how many results came back, notes that coverage appears thin, and offers four options: broaden the search query, try a different research tool, search the web with results tagged `[web search — verify]` for checking against a primary source, or flag the question as unverified and stop. The point is that a lawyer decides whether to accept lower-confidence sources.